**When long answers arrive too slowly**

A startup sells a live meeting assistant that drafts follow-up notes as a call ends. Customers like the notes but complain about watching the text crawl out. The team has been trimming the notes to hide the wait, and it would pay more to get the full text sooner.

Fast mode on Claude Platform addresses this speed requirement. It delivers up to 2.5x higher output speed at premium pricing, and it is available on supported models only.

The team makes two checks before adopting it. First, it confirms that its Claude model is among those that support fast mode. Second, it weighs the premium pricing against its production budget, since speed and cost are both criteria in choosing a model. The 2.5x figure is an upper limit, so the team plans for a gain of up to that amount.